Get Plugin is an endpoint of the Plugins API, part of the Claude API. Its route is `GET /v1/organizations/plugins/{plugin_id}`, and it retrieves one Plugin by ID. The path parameter `plugin_id` is a string that begins with the prefix `plugin_`, such as `plugin_01JyHfbRkZvD1gW7oTqXc3Ne`. A successful call returns a Plugin object. The endpoint, like the whole Plugins API, is available only to Claude Enterprise organizations, and organizations with HIPAA readiness enabled cannot use it.

```
GET /v1/organizations/plugins/plugin_01JyHfbRkZvD1gW7oTqXc3Ne
```